**A Zoom bot that never gets into the meeting**

When every join attempt by a Meeting SDK bot fails, the user who holds the OBF token (the user on whose behalf the bot joins) may be absent. The Zoom plugin's Meeting SDK Bot (Linux) guide advises confirming that this owner has arrived, raising `join_retry_attempts` or `join_retry_interval_ms`, and holding off until the meeting's start time. It also suggests considering a webhook for the owner's `meeting.participant_joined` event. The symptom to recognize is the message "owner not in meeting".